Nadia teaches evening programming classes, and her students keep asking what a small but working conversation app built around an AI agent looks like. She wants one example she can put on the projector without scrolling through thousands of lines.

Simple Chat App fits that need. It lives in the `simple-chatapp` directory of the GitHub repository anthropics/claude-agent-sdk-demos, and it is a minimal chat application whose purpose is to demonstrate the Claude Agent SDK. It pairs a React frontend with an Express backend.

Its README calls it an example app for demonstration purposes and lists what to consider before production use: isolating the SDK, persistent storage, transcript syncing and authentication. Nadia can therefore present `simple-chatapp` as a teaching example of the SDK and use that list to show what a demo leaves out.